**Q: Simplest config to fire a test script whenever Claude Code writes a file, without holding Claude up?**

Use a `PostToolUse` hook, which fires on tool calls, with a matcher of `Write` and the `async` flag:

```json
{
  "hooks": {
    "PostToolUse": [
      {
        "matcher": "Write",
        "hooks": [
          {
            "type": "command",
            "command": "/path/to/run-tests.sh",
            "async": true
          }
        ]
      }
    ]
  }
}
```

Swap `/path/to/run-tests.sh` for your own script. It runs after every `Write` tool call, and because of `"async": true`, Claude continues working immediately while the script executes in the background. The hook must be `type: "command"`, since that is the only type with an `async` field. Being asynchronous, it can't block or control what Claude does.